Seven planning topics are listed for an advisor to consider ahead of a client review when the `/pre-meeting` skill of Claude for Financial Advisors prepares its document. They cover rebalancing, harvesting tax losses, converting to a Roth, planning around required minimum distributions and qualified charitable distributions (RMD / QCD), funding a 529, reviewing beneficiary and estate documents, and gaps in insurance or liability coverage. Anthropic's pre-meeting template groups these checkboxes under the heading Planning Opportunities.